The founder of a wedding-planning app signed up for Claude Models on Google Cloud (Anthropic managed) and handed a workspace ID to the Ruby developer. The developer reached for `Anthropic::VertexClient`, having seen it mentioned for Google Cloud.

That class is for the Google-managed offering. For the Anthropic-managed one, the Anthropic Ruby SDK provides `Anthropic::GoogleCloudClient`, which is in beta. It ships inside the main `anthropic` gem and needs the `googleauth` gem as well:

```bash
bundle add anthropic
bundle add googleauth
```

The workspace ID can be given to the constructor with `workspace_id:`:

```ruby
client = Anthropic::GoogleCloudClient.new(workspace_id: "your-workspace-id")
```

Alternatively, the deployment can set the `ANTHROPIC_GOOGLE_CLOUD_WORKSPACE_ID` environment variable, which keeps the ID out of the app's code. Either way, the wedding app should switch classes and keep the client's beta status in mind.